Anthropic's support-desk prompt audit broke its Claude Opus 5 results down by the pattern removed from the system prompt. Two removals lowered cost: deleting "verify twice" cut the cost per ticket by a third, and deleting "be maximally thorough" cut it almost as much. Three others raised accuracy by 7 to 11 points each: the retired thinking setting, the contradictory rules, and the hand-rolled scratchpad. The evaluation used 44 deterministically graded tickets and was reported on August 8, 2026.